A florist's delivery site receives short notes from buyers, and its developer has already written a Pydantic class for the labels she wants. What she lacks is the call that makes Claude fill in that class.

In the Python SDK for the Claude API, the call is `client.messages.parse()`. It uses structured outputs, which make the response follow a JSON schema, and the class itself goes in the `output_format` parameter:

```python
from pydantic import BaseModel

client = Anthropic()


class Classification(BaseModel):
    category: str
    confidence: float
    tags: list[str]
    sentiment: str


feedback_text = "Lovely roses, but they came a day late."
response = client.messages.parse(
    model="claude-opus-5-6",
    max_tokens=1024,
    output_format=Classification,
    messages=[{"role": "user", "content": f"Classify this feedback: {feedback_text}"}],
)
```

The client comes from `Anthropic()`, the model is `claude-opus-5-6`, `max_tokens` is 1024, and the buyer's note is inserted into a single user message after the words "Classify this feedback:".